**Persistent 404 on every message read: two organization-level causes**

If every Safety Cases API message read (a request to read a flagged message) keeps returning 404 after you have checked the limits on message reads and retried later, raise two possibilities with your Anthropic account team. Anthropic may not have turned on message reads for your organization. Alternatively, your organization may no longer have Anthropic's approval to turn off Anthropic Human Review.